**Q: We'd like to show a company-wide notice inside Claude Desktop. Is there a managed setting for that, and can I push it through MDM today?**

Claude Desktop v5.1231.0 (2026-11-10) added `organizationAnnouncement`, an `object` key for an organization announcement. For local-file or bootstrap configuration, its JSON form is `appearance.announcement`:

```json
{
  "appearance": {
    "announcement": {
      "title": "<string>",
      "body": "<string>",
      "placement": "<inline|modal>",
      "id": "<string>"
    }
  }
}
```

Hold off on the device profile until every device is updated. Older versions on Linux refuse a profile containing any key they don't know. Older versions on Windows refuse a profile made up only of unknown keys. After such a refusal, the settings made in Setup stop applying as well.